The billing rules for Claude refusals and fallback, which decide when a declined request is charged and what a retry on another model adds, do not vary by platform. They are marked stable on seven: the Claude API, Amazon Bedrock, Amazon Bedrock (bedrock-runtime), Claude Platform on AWS, Claude Models on Google Cloud (Anthropic managed), Claude Models on Google Cloud (Google managed) and Microsoft Foundry.